`wrkspc_` is the prefix of every workspace ID on Claude Platform on AWS, and an alphanumeric identifier comes after it. You are prompted to create a workspace by the AWS Console after organization setup is complete. The ID is then available in two places: under **Workspaces** on the Claude Platform on AWS service page in the AWS Console, and in the Claude Console.